`client.join()` is the call that enters a meeting in the Zoom Meeting SDK Web Component View, where `client` is the instance returned by `ZoomMtgEmbedded.createClient()`. According to the `zoom-meeting-sdk-web-component-view` skill in the partner-built Zoom plugin of anthropics/knowledge-work-plugins, four parameters are required. `signature` is a string holding the SDK JWT from the backend, `sdkKey` is a string holding the SDK Key / Client ID, `meetingNumber` is a string or a number, and `userName` is the display name as a string.

```javascript
await client.join({
  signature: signature,
  sdkKey: sdkKey,
  meetingNumber: meetingNumber,
  userName: userName,
});
```